To find out which files users viewed in Claude.ai, query the Compliance API feed at GET `/v1/compliance/activities`. A record of a view always identifies the file through `claude_file_id`, with a value shaped like "claude_file_01HX...". Code that parses the record should tolerate `filename`, `claude_project_id` and `claude_artifact_id` being absent or null. The object holding these fields is ClaudeFileViewed, and its `type` is `claude_file_viewed`.